A `confirm` callback, which approves calls for the Anthropic TypeScript SDK's beta computer toolset, should display the tool name and its input with all invisible characters escaped. The input may be relayed screen content, and the text that the approver reads has to match the action that executes. `JSON.stringify` is not enough alone, since non-ASCII characters pass through it unchanged. Escape them yourself, as here, where `ctx` is a `BetaComputerConfirmContext`:

```ts
const escape = (ch: string) => `\\u{${ch.codePointAt(0)!.toString(16)}}`;
const shown = JSON.stringify(ctx.input, null, 2).replace(/[^\n -~]/gu, escape);
```